**Q: Claude Haiku 5.5, agent loop, the user adds a request mid-run. Where in `messages` does it go?**

Put it in the `user` message that returns the tool results, as a `text` block after the last `tool_result` block. Don't use a system message for it. The same applies to Claude Sonnet 5.5. Both models are trained to resist prompt injection through tool results and might ignore a system message that comes right after one.

```json
{
  "role": "user",
  "content": [
    { "type": "tool_result", "tool_use_id": "toolu_01", "content": "12 passed, 0 failed" },
    { "type": "text", "text": "Also update the changelog before you finish." }
  ]
}
```

With several `tool_result` blocks in that message, the `text` block follows the final one. This is a Messages API pattern for those two models; on other supported models, a system message after the tool results can relay the user's words.